Three small modules make up the Claude wrapper in a landscaping quote tool: one calls `/v1/agents`, one calls `/v1/sessions`, and one calls `/v1/environments`. The maintainer likes each module to open with a docstring describing how the service handles data. She has filled in the sessions module and is unsure whether the other two need different text.

All three paths belong to Claude Managed Agents, a beta feature using the header `managed-agents-2026-04-01`, and one set of data handling terms applies to all of them:

- Zero data retention (ZDR): not eligible, except for self-hosted Managed Agents under Legacy ZDR.
- HIPAA: not eligible, across all Managed Agents sub-features.

She can put those two lines in the agents, sessions and environments modules alike. The sessions docstring deserves one more sentence: sessions are stateful resources, and transcripts persist until you delete them.